**Surely an archived Claude Managed Agents environment has gone quiet for good? I remove it from my tracking table on `environment.archived`, and a later event for it crashed my handler.**

Archiving isn't the last event an environment can send. Deleting it fires `environment.deleted` even if it was already archived, and `memory_store.deleted` behaves the same way for an archived memory store. Let the handler accept a delete for a resource it has stopped tracking.

Don't try to retrieve the resource in that branch either. These two events, like `agent.deleted` and `deployment.deleted`, leave no object to fetch, and the event is final. Ordering isn't guaranteed, so a `.deleted` can even arrive ahead of the `.archived` for the same resource.